Row 4,112 of Noor's survey analysis came back oddly, and she wants its trace. The surveys went to the Claude API as a Message Batch, and so far she has been guessing at the right trace from timestamps.

Two attributes make the lookup exact. For a request in a Message Batch, the Claude API's OpenTelemetry span `anthropic.messages.create` adds these strings:

| Attribute | Value |
| --- | --- |
| `anthropic.message.batch.id` | The ID of the batch that the request is in |
| `anthropic.message.batch.request.custom_id` | The request's `custom_id` |

The `custom_id` also labels the request's entry in the batch's results, so it joins results to traces. Noor reads the `custom_id` from the odd entry, then filters spans on it together with the batch ID. The search can return more than one span, because the API can process a batch request more than once.